Passing unused allowance from a light user to a heavy user isn't possible on the Claude Team plan, and neither is splitting one member's usage limits between two people. Limits are neither transferable nor shareable between team members. They stay with the seat they belong to, and every Team plan seat is meant for a single named individual.